**Setting up a send-to-user tool for async work**

A send-to-user tool gives Claude a way to deliver a message to the user while async tool calls on the Claude API are in progress. Setup has two parts. The tool is declared in `tools` on the first request, just as the wait tool is. The system prompt then instructs Claude to use the tool for reports made while calls are running and to answer in ordinary text when none is running.